An events company keeps separate Anthropic workspaces for its festival app and its conference app. A Python batch script must use the festival workspace, yet the shell already exports `ANTHROPIC_GOOGLE_CLOUD_WORKSPACE_ID` for the conference one. The developer has been unsetting the variable by hand.

On Claude Models on Google Cloud (Anthropic managed), a workspace ID passed when creating the SDK client (in beta) overrides that variable:

```python
from anthropic import AnthropicGoogleCloud

client = AnthropicGoogleCloud(workspace_id="wrkspc_01AbCdEf23GhIj")
```

The option is `workspaceId` in TypeScript and PHP, `WorkspaceID` in Go, `.workspaceId()` in Java, `.workspace_id()` in Rust and `GoogleCloudClientOptions.WorkspaceId` in C#.

Unsetting the variable without passing a value is the risky path: with neither one, the client raises an error unless the base URL is set. Organization-level routes, user profile routes and routes under `/v1/compliance/` are exceptions that need no workspace ID.